**Autocomplete on `AnthropicBeta` doesn't list the beta I was told to use**

*Hi! A teammate gave me the name of a new Claude API beta header, but when I type `AnthropicBeta.` in my Java project nothing matches. Did I get the wrong name?*

Possibly the name is fine and your SDK version simply predates it. A beta header is the value that switches on a beta feature, and the Anthropic Java SDK lets you build one from text with the `of(String)` factory, which takes any string:

```java
import com.anthropic.models.beta.AnthropicBeta;

AnthropicBeta beta = AnthropicBeta.of("some-new-beta-2026-01-01");
```

Put your header's name in place of the placeholder, add the value with `.addBeta()` on the message parameters, and send the request through `client.beta()`. This route is mainly for the period before an SDK release adds a constant.